**What happens to arguments when a Claude Code skill has nowhere to put them**

Input typed after a skill name still reaches Claude when nothing in the skill's content takes it. Claude Code looks at whether any placeholder received an argument, counting `$ARGUMENTS`, indexed forms like `$1`, and named arguments. If none did, the input is attached after the rest of the skill content in the form `ARGUMENTS: <your input>`.